**Compliance records, quality checks and prepared agents**

For compliance, every Zoom Cobrowse session should be tracked, and for quality assurance, the actions that agents take should be logged. On the staffing side, support agents should be trained on privacy controls, and the team should settle on best practices for using annotations to direct customers on screen. The Zoom plugin's co-browsing guide gives these four recommendations, placing the first pair under "Session Logging" and the second pair under "Agent Training".